Beyond the Claude Desktop app, Claude Cowork can be used on the web and in the Claude mobile app, as far as the organization's settings allow. Members on an Enterprise plan who can't find it there may be waiting on an Owner, because web and mobile access depends on a setting that starts out off. That setting is named "Cowork in the cloud." The exception is the unified Claude experience, which combines Chat and Cowork and reaches web and mobile without it.